**Q: Before I dig into the code, can you walk me through the path a message takes on the Zoom Video SDK command channel? Which calls does the sending side make, and how does the other side find out?**

The Windows example in the Zoom plugin (in Anthropic's knowledge-work-plugins repository) describes the command channel, which carries custom data between participants, as a flow with two sides. The sender first calls `getCmdChannel()` to obtain the channel, then calls `sendCommand()` or `sendCommandToAll()` to transmit. The receiver gets the message through the `onCommandReceived(sender, command)` callback, which supplies both the participant who sent it and the command itself. The example's own C++ code does all its sending through `sendCommand`, as in this line:

```cpp
ZoomVideoSDKErrors err = m_cmdChannel->sendCommand(user, command.c_str());
```